**The `ttlMs` parameter of `events/subscribe`**

`ttlMs` is an optional, nullable integer in the `events/subscribe` request of the MCP Events Extension proposal (SEP-3415, 2026-10-05). It carries the client's suggested lifetime for a webhook subscription, in milliseconds, and it has three forms:

```jsonc
{ "ttlMs": 3600000 } // suggest one hour
{ "ttlMs": null }    // request no expiry
{ }                  // field omitted: server default
```

A short-lived session should suggest a value in minutes. A long-lived tenant that holds many subscriptions can suggest days or more.